Halfway through a quarter, a junior accountant is asked to tidy up his company's TRES Finance configuration. He worries that one of the switches could disrupt the books and wants to know which ones are dangerous.

The tres-settings-management skill in the TRES Finance plugin for Claude Code names six potentially dangerous settings and tells Claude to add a warning for each:

- `costBasisStrategy`: changing it mid-period can cause recalculations across the entire org.
- `disableAutoCommit`: stops all automatic data processing.
- `skipCostBasis`: disables cost basis entirely.
- `commitStrategy: SKIP_ALL`: fully disables a platform's data pipeline.
- `enableMultiEntity`: a structural change that is hard to reverse.
- `allowShort`: enables short positions in cost basis.

Because he is working mid-period, the `costBasisStrategy` warning applies directly to him. In the skill's workflow for changing org settings, the warning comes after the before/after comparison and before Claude asks for approval.